**What does MyChatBot in the Claude marketplace actually do?**

MyChatBot gives a business an AI sales agent, meaning an automated assistant that holds conversations with customers. The agent works in four places: the business's own website, Telegram, WhatsApp and Instagram. According to its Claude marketplace listing, it answers questions, recommends products, captures leads and takes orders around the clock. The listing's tagline is "Build and run an AI sales agent for your business". What you add to Claude is a connector, which lets you build and run that agent from your Claude chat.